After nearly installing a misspelled lookalike package, a DevOps engineer began keeping a hand-written list of trusted local Model Context Protocol (MCP) servers. He wants to know where a shared fix would live.

That question is on the discussion agenda of the MCP Security Interest Group as "Supply-chain integrity: protocol, registry, or companion standard". The topic is open, with no champion assigned, so the choice among those three homes remains undecided. It matches the group's scope on supply chain and provenance, which covers the integrity of locally executed server binaries and packages (typosquatting, unpinned dependencies, unsigned artifacts) and how clients can verify what they spawn. He can join the discussion in `#security-ig` on the MCP Contributors Discord. Running and securing the hosted Registry service is separate work that belongs to the Registry Working Group.